Claude Code places no limit on agentic turns by default. A print-mode (`-p`) run can be bounded by passing a number to the CLI flag `--max-turns`, which has no use outside that mode. This command allows three turns:

```bash
claude -p --max-turns 3 "query"
```

Queued input is not lost when the limit is hit under `--input-format stream-json`. A waiting message remains in the queue and begins a new turn, which gets a limit of its own.